Tomás, a firmware engineer, typed several constant names in lowercase in his Claude Code prompt and is about to retype them in capitals. With vim editor mode on (`/config` → Editor mode), he can select text with `v` or `V` and transform it in visual mode. `U` uppercases the selection, `u` lowercases it, and `~` toggles case.

Other keys act on the selection too. `d` or `x` deletes it, `y` yanks (copies) it, and `c` or `s` changes it. `p` or `P` replaces it with the register contents, and `r{char}` replaces every selected character, so `r-` yields dashes. `>` and `<` indent or dedent the selected lines, and `J` joins them. `o` swaps the cursor and the anchor of the selection. Text objects such as `iw`, `aw` or `i"` select a word or quoted text.